Setting up communication between the two instances of a Zoom App, one in the main client and one in a meeting, starts with an import and a configuration step in the example from the Zoom plugin's zoom-apps-sdk skill. The SDK comes in through `import zoomSdk from '@zoom/appssdk'`. The app then names the capabilities for connecting, sending and listening, along with version `'0.16'`, by passing them to `zoomSdk.config()`:

```javascript
await zoomSdk.config({
  capabilities: ['connect', 'postMessage', 'onConnect', 'onMessage'],
  version: '0.16'
});
```